A designer asks the legal team about a change that sounds harmless on its face. The lawyer suspects a detail could change the answer but does not want to bury the designer in a questionnaire.

The trap check in the `is-this-a-problem` skill, part of the product-legal plugin in Anthropic's GitHub repository anthropics/claude-for-legal, covers this case. A trap is a question that is fine on the surface but has a twist. When one might be present, the skill tells Claude to ask the one catch question before answering: "One question, not a checklist."

What happens next depends on the reply. If it suggests a real issue, Claude is to flag the matter for research and route it. The skill tells Claude not to pattern-match to a legal conclusion from the question alone, and to research the applicable doctrine for the specific fact pattern before concluding whether there is a problem.